**`event.delta.stop_reason` in the Anthropic Python SDK**

`event.delta.stop_reason` holds the reason Claude stopped generating when a Messages API response is streamed through the Anthropic Python SDK. The attribute belongs to events whose `type` is `"message_delta"`. Open the stream with `client.messages.stream`, loop over its events, and confirm that the value is set before acting on it.

```python
client = anthropic.Anthropic()

with client.messages.stream(
    model="claude-opus-5-6",
    max_tokens=1024,
    messages=[{"role": "user", "content": "Hello!"}],
) as stream:
    for event in stream:
        if event.type == "message_delta":
            stop_reason = event.delta.stop_reason
            if stop_reason:
                print(f"Stream ended with: {stop_reason}")
```